**The minimum a skill needs, and what is optional**

An author packaging a skill for Claude can leave out executable code, reference documentation and output files, because the `scripts/`, `references/` and `assets/` directories that hold them are optional bundled resources. What cannot be omitted is a name, a description and a body of instructions. The first two are the `name` and `description` fields in YAML frontmatter, and the instructions are written in Markdown. All three live in the required file `SKILL.md`, as laid out by the skill-creator guide kept in the plugin-dev plugin for Claude Code.